**If I redeploy the EFS stack with a newer template file, do the parameters I leave off pick up the file's values? Also thinking of renaming the bucket while I'm there.**

No to the first, and avoid the second. You update an Enterprise Frontier Safeguards (EFS) CloudFormation stack by rerunning your `aws cloudformation deploy` command with its `--parameter-overrides` part. Any parameter you omit keeps its old value, even when the file holds a different one.

As for the rename, changing `BucketName`, `OrganizationId` or `UserProfileId` after "Test setup" has passed cuts off Anthropic's access to that bucket. Settle the name before the first deploy: `BucketName` allows lower-case letters, digits and hyphens, with no dots.